**Q: I was under the impression that the Shippo plugin for Claude only works with USPS. Is that right?**

No, it reaches well beyond USPS. According to its Claude marketplace listing, the Shippo plugin connects you to "USPS, UPS, FedEx, DHL, and 40+ carriers." USPS is one of four carriers that the listing mentions by name, alongside UPS, FedEx and DHL. The listing gives the purpose of these connections as letting you handle a shipment end to end right inside Claude. In practice, that covers comparing rates among the carriers, buying the label, and tracking the package, all within the conversation.